**Q: What should I check in the Terraform plan before confirming the removal of Anthropic's access to our EFS S3 bucket? I can't lose the data.**

Read the list of resources. Each one must be an `aws_iam_role` or an `aws_iam_role_policy`, and you type `yes` only once you've verified that. Removing just the roles and their policies is what preserves your data.

For Enterprise Frontier Safeguards (EFS, in beta), the removal command is in the header of the bucket's Terraform file. Run it from the folder holding that file, with the region and values you used at setup. You'll see warnings about `-target`, which are expected.

Run it only after the storage destination's delete finishes or your Anthropic account team says so.